**Q: Who checks a new knowledge base article before it goes out, and how often should open bug notices be touched, according to /kb-article?**

The `/kb-article` skill in Anthropic's customer-support plugin includes a review and maintenance schedule, on the grounds that knowledge bases decay without maintenance. New article review happens before publishing. It consists of peer review, plus an SME (subject matter expert) for technical content. Bug notices are what the skill calls known issue articles, which document a known bug or limitation with a workaround. The schedule handles those weekly, and the task is to update the status on all open known issues.